Three teams at a consumer electronics maker, working on a firmware assistant, a procurement bot and a translation pipeline, each have someone preparing paperwork for Anthropic's safeguards program. Each assumes that its team needs its own submission.

Enterprise Frontier Safeguards (EFS, in beta) takes a single application for the whole company. On Claude Platform, Claude Platform on AWS and Claude Models on Google Cloud (Anthropic managed), it goes through the Verification Portal, Anthropic's site for applying to programs. The company submits it from the organization where it plans to use EFS or the data retention exemption, which lets an organization that already has Legacy zero data retention use supported retention-requiring models under it.

The three teams should first find out whether anyone has applied, because a company that already applied shouldn't apply again. Government works differently: each agency applies separately.